An agency designer has two client templates in the same folder and wants to see all the slides of each at a glance before choosing which arrangements to build on. After previewing the second template, she finds the first preview has been replaced.

The tool involved is `scripts/thumbnail.py` from the `pptx` skill in Anthropic's anthropics/skills repository. It makes a labeled grid of every slide, meant for picking template layouts:

```
python scripts/thumbnail.py deck.pptx [prefix]
```

The optional `prefix` argument defaults to `thumbnails`, and that default overwrites the grids of any other deck done in the same directory. The skill therefore says to pass `prefix`, so a different prefix for each client keeps both sets of grids. The script works on `.pptx` files only, not on `.potx` templates.